A travel-booking company has services in six languages calling Claude, and an architect wants them all to retry the same number of times when quick-output requests are throttled. A setting copied from the Python service isn't accepted elsewhere.

The Anthropic SDKs retry `429` errors from fast mode (`speed: "fast"`, on a model such as Claude Opus 5.5) up to two times by default, and each language spells the retry count option its own way:

| SDK | Option |
| --- | --- |
| Python | `max_retries` |
| TypeScript, PHP | `maxRetries` |
| Java | `.maxRetries()` |
| C# | `MaxRetries` |
| Go | `option.WithMaxRetries()` |
| Rust | `.max_retries()` |

In Python, a single call can carry the value through `client.with_options(max_retries=0).messages.create(**params)`. The architect picks one number and has each service apply it with its language's spelling.